**Amplitude, Mixpanel and Heap: one connector category**

For product analytics, Amplitude is the MCP server that comes included with Anthropic's Data Analyst plugin, while Mixpanel and Heap are named as other options. The three products share one connector category, so the plugin's files do not need to name any of them. They use the placeholder `~~product analytics` instead, which stands for the tool of that kind that the user has connected. The plugin's home is the GitHub repository anthropics/knowledge-work-plugins.